Reversia's roadmap, as described in Anthropic's case study, planned two further uses of Claude in the Shopify translation platform. With automatic quality scoring, Claude would evaluate its own translations before publication and flag segments below a confidence threshold, so merchants would review only what needs attention. With persistent brand memory, the system would learn each merchant's preferences over time, making translations progressively more on-brand without additional glossary configuration. The glossary is the set of translation rules that merchants define.